**What the Onboarding Skill Does in Claude for Manufacturing**

Claude for Manufacturing is a plugin in Anthropic's `anthropics/claude-plugins-official` GitHub repository, published as a reference implementation that is not actively maintained. Among its twelve skills, `onboarding` is the one that prepares the plugin for a single plant on first run.

The skill begins by learning which systems the plant uses for ERP (orders and invoicing), CAD (design), CMMS (maintenance) and documents, and it tests the four connectors the plugin supports. It then accepts a bulk drop of the plant's own documents, which lets it limit its questions to what those documents leave unanswered. It profiles the folder where the plant's exports land and conducts a time interview that includes a check for clock skew.

None of this depends on having a connector; the skill's compatibility note reads "Requires none." Its outputs are a Plant context memory block, which includes the commercial rates the plant has confirmed, and a rendered config profile page.

Those outputs matter because of how the plugin is organized. Every configurable value belongs to onboarding, and no skill hard-codes one. Nine other skills read what onboarding produces.

The expected respondent is a quality manager, a supervisor, an estimator or a plant manager, and explicitly not an IT admin. The skill therefore instructs Claude to phrase questions in that person's language and to put them one at a time. When the person replies "I'd have to ask," Claude is told to accept that as a complete answer.